The Transcript file is the fallback on Claude Platform for a flagged message that was sent with a user profile. The beta Safety Cases API refuses such a message to an access token (the credential with the `flagged_messages:read` scope) and answers the read with a 404 error. Anthropic writes the Transcript file for that message to the workspace's Case bucket instead. This fallback depends on the workspace having a Case bucket.